**Q: Since the Clinical Trial Forecast integrator rewrites its synthesis file each time, doesn't newer research simply overwrite older findings without a trace?**

That isn't what the prompt asks for. In Anthropic's Clinical Trial Forecast skill (repository anthropics/life-sciences), the integrator prompt does have the agent rewrite `knowledge/{{section}}.md`, the synthesis for one report section, but it sets a rule for what survives: "Preserve every established fact and citation from the previous version unless a new source contradicts it (then say so explicitly)."

By default, then, earlier facts and their citations stay in the new version. The one stated exception is a contradiction from a new source, and in that case the agent must state the contradiction in the synthesis instead of changing the content silently.